**What exactly is Perplexity? Is it just another chatbot?**

Perplexity is a conversational answer engine, a startup founded in 2022. It combines large language models (LLMs) with information on the internet, so a user asks a question and gets a comprehensive, contextually relevant answer in return. Its responses include citations, which help users verify the factuality of the chatbot's sourcing. Anthropic's customer story about Perplexity describes the company's mission as changing the way people seek and discover information online using generative artificial intelligence, and says Perplexity used the Claude model family to deliver factual and relevant search results.